**Q: Each case in our Claude API eval makes the model retrieve a document, reason over it and format the answer. Variant B scores lower than A and we can't tell why. Are compound cases a mistake?**

It depends on what you want from the eval. A case that needs retrieval and reasoning and formatting shows 0 whenever any one of the three breaks. For a headline number that is fine, and you can keep such cases.

For diagnosis it is a limitation, because a retrieval miss and a formatting slip produce the same zero. Since you want to know why the variants differ, use cases that each test one capability. A separate set for each of retrieval, reasoning and formatting shows where B falls behind.